**`caching` and effort with the advisor tool**

`caching` for the advisor tool (`advisor_20260301`, beta on the Claude API) should be enabled only for conversations in which you expect three or more advisor calls. Effort is a second setting that touches advisor usage: lowering it can make the executor model, which does the task, call the stronger advisor model less often. To see what that means in practice, compare effort levels on your own models and workload, running each level both with the advisor and without it.